**Q: I usually remember a judge's name or one of the parties, not the case itself. I assume the Bloomberg Law plugin for Claude can still search that way?**

Yes, that assumption holds. The Bloomberg Law plugin, listed in the Claude marketplace, lets users search court dockets across six things: cases, parties, courts, judges, filings, and keywords. A judge or a party is therefore among the things you can search on, as is a court, a filing, or a keyword. The dockets come from the federal and state collection that Claude reaches through Bloomberg Law MCP, and the plugin's tool list includes `BLAW__docket_search`.